**Q: Is there a built-in ceiling that stops a Claude Agent SDK agent from looping or spending too much, or do I have to set one?**

You have to set it, because both caps are off when unset. Limit the turn count with `maxTurns` (TypeScript) or `max_turns` (Python), and limit spend with `maxBudgetUsd` or `max_budget_usd`.

When a turn reaches a cap, the run ends with a result message, and its subtype tells you which cap was hit:

| Cap | Result subtype |
| - | - |
| Turns | `error_max_turns` |
| Spend | `error_max_budget_usd` |

Plan for an exception as well. A single-shot `query()` yields the cap result and then raises, so wrap the message loop in a try block if your program should continue.